The database administrator at a regional news outlet already runs Postgres, and a colleague has asked her to store a graph of people, organizations and their links that was extracted with Claude. She would rather not operate a separate graph database.

The schema in the Claude Cookbook guide "Knowledge graph construction with Claude" maps directly onto three Postgres tables:

```
entities(id, name, type, summary)
relations(source_id, target_id, predicate)
aliases(entity_id, alias)
```

`entities` holds the graph's nodes, each with a name, type and summary. `relations` holds the typed edges between them, with the relation's wording in `predicate`. `aliases` ties alternative names to an entity, such as "Edwin Aldrin" for Buzz Aldrin. The guide suggests this move, or a property graph like Neo4j or Neptune, once the graph outgrows in-memory NetworkX at a few hundred thousand edges. The extraction and resolution code needs no change.